**Skipping the `5h:` segment when Claude Code sends no rate limit data (Bash)**

A Bash status line script for Claude Code should add its five-hour usage segment only when there is a number to show. `rate_limits` is missing before the first API response, and for users outside claude.ai Pro, Max, Ultra or a Claude apps gateway with spend limits. The approach is to leave the variable blank in that case and check it with `-n`. The blank value comes from ending the jq filter with `// empty`.

```bash
input=$(cat)
FIVE_H=$(echo "$input" | jq -r '.rate_limits.five_hour.used_percentage // empty')
[ -n "$FIVE_H" ] && LIMITS="5h: $(printf '%.0f' "$FIVE_H")%"
```